**Why a Claude Code hook fires when the command doesn't start with the pattern**

`npm test && git push` begins with `npm`, yet it triggers a Claude Code hook filtered on `Bash(git *)`, because each subcommand gets examined. `FOO=bar git push` triggers it as well, since the leading assignment is dropped before comparison. Likewise `echo $(rm -rf /)` satisfies `Bash(rm *)`, as Claude Code looks inside `$()` and backticks, while `echo $(date)` contains nothing matching `rm *` and skips the hook. These are the matching rules for Bash patterns in a hook handler's `if` field.